**What should I write into history for an async tool call that I killed?**

Write a `failed` result saying the outcome is unknown. This is the Python cleanup in Anthropic's async tool loop tutorial for the Claude Messages API:

```python
def end_running_calls() -> None:
    unsent = take_finished(0)
    stopped_text = (
        "This tool call was stopped before it finished. Its outcome is unknown."
    )
    for tool_use_id in running:
        unsent.append(
            {
                "type": "tool_result",
                "tool_use_id": tool_use_id,
                "content": f"{packages[tool_use_id]}: {stopped_text}",
                "status": "failed",
            }
        )
    running.clear()
    packages.clear()
    stop.set()
    executor.shutdown(wait=False, cancel_futures=True)
    if unsent:
        add_results(unsent)
```

The names are the program's own. `take_finished(0)` collects final results that finished but went unsent, `running` tracks calls still in progress, and `packages` gives the package name for each call ID. After clearing both, the function calls `stop.set()`, shuts down the executor and cancels its pending futures. If there are results, `add_results` stores them in the conversation history.